"Let's wait until we see the new format show up, then update," suggests a developer at a solar panel quoting service. The team checks Anthropic's access records with two tools: Anthropic's binary and a script of its own.

Waiting is the wrong plan for the Access Transparency transparency log (beta). A leaf version is the fixed set of event fields that gets hashed into the log. Once an `axt-verify` release that rebuilds a new leaf version is published, the organization should assume its log can start writing that version at any time. That release of Anthropic's open-source verifier should be installed as soon as it is published.

The home-made script faces the same deadline. Before the log switches, it needs the new version's fields and the rule for which entries to rebuild for a served event.